**A little nervous here: I used `/v1/agents` to create an agent in Claude Managed Agents. If I call that URL again just to look, will it make another one?**

It won't, as long as you send a `GET`. The method decides what happens at `https://api.anthropic.com/v1/agents`: a `GET` with no body lists your existing agents, while a `POST` with a JSON body creates one. Plain `curl` without `-X POST` or `-d` issues the `GET`:

```bash
HEADERS=(
  -H "Content-Type: application/json"
  -H "x-api-key: $ANTHROPIC_API_KEY"
  -H "anthropic-version: 2026-10-21"
  -H "anthropic-beta: managed-agents-2026-04-01"
)

curl https://api.anthropic.com/v1/agents "${HEADERS[@]}"
```

The listing uses the common Managed Agents headers shown above, with `anthropic-beta: managed-agents-2026-04-01` among them.